An infrastructure developer called Henrik keeps all of his company's setup in code. One gap remains: the outside storage entries in their Anthropic organization, which he records in a text file. He wants his Rust program to register, inspect and edit them instead.

External storage is a beta organization resource in the Anthropic Rust SDK, reached through `client.beta().organization().external_storage()`. `create(ExternalStorageCreateParams)` makes a new entry with `POST /v1/organizations/external_storage`. For an existing entry at `/v1/organizations/external_storage/{external_storage_id}`, `retrieve(ExternalStorageRetrieveParams)` reads it with GET and `update(ExternalStorageUpdateParams)` changes it with POST. Each of these three returns `BetaExternalStorage`. To replace his text file, Henrik calls `list(ExternalStorageListParams)`, which sends `GET /v1/organizations/external_storage` and returns `Page<BetaExternalStorage>`.

```rust
// params: ExternalStorageListParams
client.beta().organization().external_storage().list(params).await
```